**Q: I've been a backend engineer for years and want specifics. What do the `code-review`, `incident-response` and `system-design` skills in Anthropic's knowledge-work engineering plugin each cover?**

All three are skills, meaning domain knowledge that Claude draws on automatically when relevant, in the engineering plugin from anthropics/knowledge-work-plugins. The `code-review` skill examines code for bugs, security issues, performance and maintainability. The `incident-response` skill triages and manages production incidents, and its coverage includes status updates, runbooks and postmortems. The `system-design` skill is for designing systems and services, which takes in architecture diagrams, API design and data modeling.